`autoMode.allow` is a list used by auto mode in Claude Code, and it can include the entry `"$defaults"`. Version 2.1.316 changed what happens when that entry is left out: an `autoMode.allow` list without `"$defaults"` no longer removes the built-in rule on scheduled-task prompts, so that rule stays in place.